A visual-effects hobbyist turned developer owns a rack of machines and wants his render-queue agent to execute there. He also expects it to pick up the naming conventions that he keeps in `.claude/skills` on GitHub, the way it did in earlier cloud tests.

Those two wishes conflict in Claude Managed Agents (beta). Loading skills (folders of agent instructions built around a `SKILL.md` file) from a repository requires mounting it on the session as a `github_repository` resource. Self-hosted sandboxes have no support for GitHub repository resources, so nothing is mounted for a scan. Repository skill discovery is something that runs in cloud sandboxes.

If loading skills from the repository is essential, he runs those sessions in a cloud sandbox and mounts a repository he trusts, since its skills load without review. Sessions on his own hardware won't get skills from GitHub.